`TUNNEL_TOKEN` comes from the host environment, and the compose file for Claude Platform MCP tunnels (research preview) gives it no default. Repeat the export in every fresh shell and after each reboot. The value depends on the flow:

```bash
# Programmatic flow
export TUNNEL_TOKEN=$(sudo cat data/tunnel-token)

# Manual flow: the value copied from the Claude Console
export TUNNEL_TOKEN='eyJ...'
```